**Telling the Python SDK which Foundry resource to use**

When Claude is called through Foundry from Python, the developer identifies their own Foundry resource by name. In the Anthropic Python SDK, that name is supplied when the client is created, while the model and messages go into each request. For a resource called `my-resource`, the `AnthropicFoundry` constructor receives the name through its `resource` argument, written `resource="my-resource"`.

```python
from anthropic import AnthropicFoundry

client = AnthropicFoundry(api_key="...", resource="my-resource")

message = client.messages.create(
    model="claude-sonnet-5-6",
    max_tokens=1024,
    messages=[{"role": "user", "content": "Hello!"}],
)
```